Between gel runs and incubation steps, Priya has short gaps of five or ten minutes, never a free afternoon. She has abandoned two online courses because each video ran close to an hour and she could not stop halfway without losing the thread.

AI Fluency for Scientists (beta), a Claude Academy course, is built from short units that suit this schedule. Every lesson takes between 2 and 7 minutes. Most lessons are hands-on exercises done in Claude, so Priya spends those minutes typing prompts and reading results instead of only watching or reading. She can finish one lesson while a centrifuge spins and pick up the next one after her samples come out, working through the course's 40 lessons a few at a time.